# Reading a Rust compaction request line by line

The snippet below, written for the Claude API Rust SDK (itself in beta), turns on compaction for a conversation with `claude-opus-5-6`. Compaction is a beta feature that is requested as a context management edit, and replies may then contain compaction blocks. `client` is an `anthropic::Client`.

```rust
use anthropic::types::beta::messages::{
    BetaCompact20260112Edit, BetaContextManagementConfig, BetaMessageParam, MessageCreateParams,
};

let mut params = MessageCreateParams::new("claude-opus-5-6", [BetaMessageParam::user("Hello")], 16000)
    .add_beta("compact-2026-01-12")
    .context_management(BetaContextManagementConfig::new().add_edit(BetaCompact20260112Edit::new()));
let message = client.beta().messages().create(&params).await?;
params = params.add_message(message);
```

**The `use` statement.** All four types live in `anthropic::types::beta::messages`. Three announce that with a `Beta` prefix. `MessageCreateParams` has no prefix, yet it must come from the beta module too rather than from `types::messages`.

**`let mut params`.** The binding is mutable because the last line assigns a new value to it.

**`.add_beta("compact-2026-01-12")`.** This call attaches the beta header for compaction. The SDK never derives a header from a beta field, so the next line cannot stand in for it.

**`.context_management(...)`.** A fresh `BetaContextManagementConfig` receives one edit through `add_edit`, and that edit, `BetaCompact20260112Edit::new()`, is the compaction setting.

**`create(&params)`.** The request goes through `client.beta().messages()`. Passing a reference leaves `params` available once the call returns.

**`params.add_message(message)`.** The complete reply joins the conversation history with its compaction blocks intact. Building the next turn from `message.text()` would lose those blocks. A reply that is empty, refused or cut off in a tool call should not be appended.